**Q: Does `/ai-inventory` save the reasoning behind a risk tier, or only the label?**

It saves both. Once a tier is chosen, the `/ai-inventory` skill in the ai-governance-legal plugin tells Claude to write the tier and a field called `tier_basis`. That field is one sentence citing the EU AI Act article or Annex entry that matched, and it is tagged `[verify against current AI Act text]`. The skill's sample record for a resume screening tool shows the pair:

```yaml
tier: high_risk
tier_basis: "Annex III(4)(a) — employment, recruitment selection [verify against current AI Act text]"
```

The skill's guardrails say that `[verify]` tags stay in outputs and must not be stripped.